For design tools, the marketing plugin in anthropics/knowledge-work-plugins comes with servers for both Figma and Canva. Adobe Creative Cloud is not among the included MCP servers, but Anthropic's connector table for the plugin names it as another option. Because the plugin describes workflows by category instead of by product, all three fall under one placeholder in its files, `~~design`.